**Reading the web fetch settings of a Bedrock agent**

Six read-only values tell a Terraform configuration how web fetching is set up on a Managed Agents agent running on Amazon Bedrock. Two List of String values cover domains, `allowed_domains` and `blocked_domains`. A Boolean named `enabled` and a Number named `max_content_tokens` follow. The remaining two have type Attributes: `permission_policy`, which governs tool execution, and `url_sources`, which says where fetchable URLs may come from. The Anthropic Terraform provider, currently in public beta, exposes all six through its `anthropic_beta_bedrock_agent` data source at this path:

```
tools.agent_toolset_20260401.configs.web_fetch
```